**No "Ask Your Org" project in my Claude sidebar. What gives?**

Check three things. Start with your plan, because enterprise search, the feature behind that project, is available on Team and Enterprise plans, so verify that your account is on one of them. Next, ask an Owner to confirm that the feature is enabled for your organization. If both of those are fine, refresh your browser, or sign out and sign back in. Keep in mind that an Owner can edit the project name during setup, so it may appear as "Ask" followed by the name they entered.